Seven common workflows for Claude Cowork, Anthropic's knowledge work agent, are collected in one place, and they include research briefs, meeting prep and recurring reports. The same document tells new users about setup and system requirements, explains the permissions model and suggests what to try first. Anthropic released it on June 5, 2026 as "The Claude Cowork product guide."